**Architecture decision record: nightly log triage across our services**

**Status.** Accepted.

**Context.** Our triage agent on the Claude API pulls the night's logs for each of forty services through a log-fetching tool that our own code executes. Each log is long, and only the error lines matter. We also want Claude to compute error counts in code, and nobody on the team wants to maintain a sandbox for that.

**Decision.** Use the code execution tool together with programmatic tool calling (PTC).

Code execution is a server-side tool: a container hosted by Anthropic, with file and bash sub-tools built in. The code Claude writes there involves no client-side execution, which removes the sandbox from our list of things to operate.

PTC lets Claude compose its tool calls into one script, and that script runs in the same code execution container. Tools appear to the script as functions. At each call the container pauses until the call has been executed, and this holds for client-side and server-side calls alike. Our log fetcher therefore keeps running in our code.

**Intended script behaviour.** Ordinary control flow does the reduction: a loop over the forty services, a filter that keeps error lines, and a branch that skips services with none. The logs are cut down in code before anything reaches Claude's context window.

**Consequences.** Token cost scales with what the script finally outputs, here a short table of services and counts, and not with the forty raw logs. Detail that the script leaves out of its output does not return to Claude, so the output has to include the lines we want Claude to explain.